The Claude API's effort parameter began as a beta for Claude Opus 4.5 on November 24, 2025. Its job was to control token usage, trading the thoroughness of a response against efficiency. Three things changed on February 5, 2026: effort no longer required a beta header, it gained support for Claude Opus 4.6, and it replaced `budget_tokens` as the control for thinking depth on new models.